**Q: How do I authenticate Claude Desktop's bootstrap config fetch with a service account? Our token rotates.**

Use the two third-party (3P) deployment settings that Claude Desktop v1.32885.1 added on 2026-08-18 as the supported replacement for `user:password@` in `bootstrapUrl`:

- `bootstrapHeaders` is a set of static headers sent on every bootstrap configuration fetch.
- `bootstrapHeadersHelper` is the absolute path of an executable that prints headers as JSON.

A rotating token is the case the helper was made for. If you set both, the helper's output is merged over the static headers. Header values are masked in diagnostics. Both keys are accepted only from device management or a local configuration file, so deliver them through one of those two channels.